**Does upgrading from Claude Fable 5 change retention terms?**

It does not. A developer moving off Claude Fable 5 finds the same rule on its successor: data retention of 30 days is required, and zero data retention is unavailable unless Anthropic expressly authorizes it. The September 1, 2026 launch set this model-specific requirement for Claude Fable 5.1 (`claude-fable-5-1`), and equally for Claude Mythos 5.1 (`claude-mythos-5-1`), the model released to Project Glasswing participants.